**`remaining` after each request of the audit example**

`remaining`, in the sense of tokens left on the countdown, falls in three steps in Anthropic's illustrative security audit. The loop uses `task_budget: {type: "tokens", total: 100000}` and one `bash` tool on the Claude API (beta header `task-budgets-2026-03-13`).

| Request | Spent | Countdown after |
| --- | --- | --- |
| 1 | 5,000 | about 95,000 |
| 2 | 6,800 | about 88,200 |
| 3 | 7,200 | about 81,000 |

Only the model sees this countdown. API responses have no remaining-budget field, and the `usage` object holds no `task_budget` information.